The Fusion MCP server, which connects Claude to a live Autodesk Fusion session, is enabled from inside Fusion. The setting is located under Preferences > General > API > Fusion MCP Server. Enabling it there is one of the requirements for using the Autodesk Fusion plugin from the Claude marketplace.